The freshness banner of `daily-production-report`, a skill in Anthropic's claude-for-manufacturing plugin, carries the one change that the plugin's downtime record contract requires when no CMMS (maintenance management system) connector is live. That change is disclosure. The record is export-sourced, and the banner names it as such, "so nobody reads a nightly export as this morning's tickets."